On Monday morning, Yuki, an operations engineer, spots Claude Code processes on a Linux development host under a colleague's account. The colleague has been on holiday since Thursday with his laptop shut, and Yuki suspects something has hung.

This is expected with Claude Desktop SSH sessions. On a Linux or macOS remote machine, Claude Code runs under a helper process that Desktop installs, named `server`. Both can keep running after Desktop disconnects or quits, so a closed laptop doesn't necessarily end them.

There is an upper limit. When Desktop hasn't connected for 30 days, the helper stops and ends every Claude Code process under it. The processes can also end sooner, for example when the user archives a session while Desktop is connected to the machine.